At a small startup, one engineer looks after a JavaScript front end, a Python data service and a component written in Rust. Each draws its libraries from a different package source, and he has little time to configure a separate checker for each one. He wonders whether one thing can cover all three without an installation project.

The Claude marketplace listing for the Socket MCP server addresses this case. It says users can audit packages from npm, PyPI, Cargo "and more," so the three named ecosystems are not presented as the full set. The audits take place right inside Claude chats, and the listing states that this works with zero setup. MCP is the Model Context Protocol, on which the Socket extension is built. For the engineer, the listing's claim means packages from all three sources can be audited in the chat.